Cross-team coordination can be removed by absorbing the work into one's own team. A dependency can also be moved earlier by sequencing the work differently, worked on in parallel with the help of an interface contract or mock, or avoided by building a simpler version. These four options for reducing dependencies on a product roadmap come from the roadmap-update skill, which belongs to the Product Management plugin in the GitHub repository anthropics/knowledge-work-plugins.